**Q: History is only for deduplication when rejoining a Claude Managed Agents session from Ruby, isn't it? Nothing in there needs a reply?**

A: Something might. While paging through `client.beta.sessions.events.list(session.id).auto_paging_each`, look for a tool call whose `evaluated_permission` is `:ask` and which has neither a confirmation nor a result. That call is still paused, and you answer it as you would a live one. Here `past` is such a tool-use event and `approve` is your own method, which should deny when nobody is watching and never allow everything:

```ruby
client.beta.sessions.events.send_(
  session.id,
  events: [{
    type: "user.tool_confirmation",
    tool_use_id: past.id,
    result: approve(past) ? "allow" : "deny"
  }]
)
```

The live tailing loop follows the same rules afterwards. It keeps streaming when `session.status_idle` has the stop reason `:requires_action`, and it answers each paused call at that call's own event.